**Showing only the sessions that are in play**

To cut the Claude Code sessions list in VS Code down to what's current, you can display just the sessions that are unread, working, or waiting for your input. The session from the Claude tab you focused most recently stays visible as well. Checking an extra status, such as **Completed**, widens the view to include all sessions in that state, while archived sessions remain out of view. The filter is called **Active** and needs Claude Code v2.1.271 or later. Find it as a toggle or, failing that, as an entry under **Filter by status**.